**Q: Web search is turned on in Claude, but it didn't seem available when I tried it earlier. Is it supposed to work every time?**

Not always. One known limitation of web search in the Claude apps is that its availability may vary based on connectivity, so having the feature enabled doesn't guarantee that a search is available at every moment. Other conditions apply too. The chat needs a model that supports web search, such as Opus 4.8 or Sonnet 4.6, and on Team or Enterprise plans an Owner or Primary Owner must enable it for the workspace. When a search is running, you'll see an indicator that Claude is searching the web.